Insight Health, which builds the AI referral coordinator MagicDocs, saw 97% of alerts in its critical alert channel close without an engineer having to step in after Claude Tag went live, according to Anthropic's September 2026 article. Claude Tag, the beta product that brings Claude into Slack, worked alongside the company's own agent, Zeus. "Everyone in the Slack channel sees both agents' reasoning and how they divide the work," said co-founder and CTO Saran Siva. "That transparency builds trust and teaches the team how to get the most value out of the agents."